**How to build a bibliography from raw identifiers with Scholar Sidekick**

Scholar Sidekick, an MCP plugin in the Claude marketplace, lets an assistant chain three tools in one prompt. The listing calls the result an end-to-end "raw IDs → exportable bibliography" workflow:

```
resolveIdentifier → formatCitation → exportCitation
```

1. **Gather the identifiers.** The resolve, format and export tools accept a single identifier or a batch. Separate the items of a batch with commas or with newlines.
2. **Resolve them.** `resolveIdentifier` returns structured bibliographic metadata for the identifiers supplied.
3. **Pick a citation style.** `formatCitation` works with more than 10,000 CSL styles, which are definitions of how a reference is written. The choices include APA, MLA, Chicago, Harvard, IEEE, Vancouver, AMA, Nature, BMJ and Lancet.
4. **Read the provenance block.** Every formatted response includes provenance metadata with four fields: `formatter`, `styleUsed`, `requestId` and `warnings`. The block exists so that users can see exactly which engine produced each citation.
5. **Pick an export format.** `exportCitation` offers nine: BibTeX, RIS, CSL JSON, EndNote XML, EndNote Refer, RefWorks, MEDLINE, Zotero RDF and CSV.

Batch input applies to these three tools. Scholar Sidekick's other tools, `checkRetraction`, `checkOpenAccess` and `verifyCitation`, are single-citation checks, so checking the entries of a finished bibliography means taking them one citation at a time.